An IT lead reports on three organizations that use Claude for Government, and her script returns numbers for just one of them.

That is how keys work in the Analytics API (beta). An admin API key created in the organization admin portal reads only its own organization. To cover all three, she creates a key in each organization, with **Usage and cost reports** selected, and runs her requests once per key.

There is a second route. A tenant administrator can create a tenant usage key, which reads usage across organizations. It has two limits: it reports by whole UTC days, and it reports without members. If the IT lead needs only daily usage across the three organizations, the tenant usage key suits her. If she needs hourly rows or a breakdown by person, she needs the per-organization keys.